Yuki just finished fake versions of the refund and email calls for a ticketing agent's tests. She is not certain that every fake is really disconnected from the live services, and the first model run is next.

The Baseline step of Anthropic's single-agent-loop-kit puts a check in between. Before a new eval runner meets a model, it is run once with no model in the loop. Each stand-in for a write (a replacement for something that would change real data) is called directly, followed by a check that nothing real changed.

The reason is ordering. The first paid run in the step is the probe, a small trial of the cheapest task and the expected heaviest one, and the probe should not be the first time a stand-in is exercised. Yuki would call her refund and email stand-ins directly first.